A customer of a secure-coding assistant picked their personal sandbox organization by mistake when connecting to Anthropic. Trying again with the company organization, they see **This partner profile is already linked to a different organization**.

In Anthropic's Verification Portal, a Claude API user profile, the record that identifies one end customer's traffic, can be linked to just one organization. When it is already attached elsewhere, the portal shows that message and refuses the new link.

Moving the profile takes these steps:

1. An admin or owner of the organization that currently holds the link opens **Linked accounts** in the portal and unlinks the profile.
2. The developer creates a new enrollment link with `POST /v1/user_profiles/{id}/action_urls`, setting `action.type` to `enroll_end_user`, and sends it to the customer.
3. An admin or owner of the company organization opens it and selects **Link profile**.